Every Monday, a platform engineer named Jonas expected a fresh dependency report that Claude produced on a schedule inside his project. This week nothing appeared, and his message box had been replaced by a notice asking him to contact his admin.

Jonas uses Projects in Claude Code (public beta). Asking for scheduled work there creates a cloud scheduled task, which runs as threads in the project. His Enterprise organization had turned off the **Project coordinator** setting, and cloud scheduled tasks in a project skip their runs while that setting is off, on Team and Enterprise alike. The setting is at **Organization settings > Projects**, so Jonas asked an Owner to turn it back on.